A museum curator inspects loaned paintings remotely by steering a colleague's camera. The app's programmer must decide what happens when the colleague says no, and how to hand the camera back afterwards.

In the Zoom plugin's Meeting SDK camera control example, `onCameraControlRequestResult(userId, result)` delivers the answer to a control request. The camera starts moving only when the result is `CameraControlRequestResult_Approve`. For any other result, such as `CameraControlRequestResult_Decline` or `CameraControlRequestResult_Revoke`, the stored `IMeetingCameraHelper` pointer is cleared. Releasing control calls `GiveUpControlRemoteCamera()` and sets the helper to `nullptr`.

```cpp
void onCameraControlRequestResult(unsigned int userId,
                                  CameraControlRequestResult result) override {
    if (result == CameraControlRequestResult_Approve) {
        OnCameraControlGranted();
    } else {
        m_currentCameraHelper = nullptr;
    }
}

void ReleaseCameraControl() {
    if (m_currentCameraHelper) {
        m_currentCameraHelper->GiveUpControlRemoteCamera();
        m_currentCameraHelper = nullptr;
    }
}
```

In the example, `OnCameraControlGranted()` calls `TurnLeft(30)` and `TurnUp(20)` on the helper.